Comments on Zoom tasks involve three APIs: one gets a task's comments, one adds a comment to a task and one deletes a task's comment. The Zoom plugin for Claude in Anthropic's knowledge-work-plugins repository maps them to four classic OAuth scopes. Adding and deleting go with `tasks_comment:write` and `tasks_comment:write:admin`, while getting comments goes with `tasks_comment:read` and `tasks_comment:read:admin`.